Adaeze is an Owner of her research institute's Claude organization and wants every new project to carry a grant code from the start.

She needs a project tag, a category for reporting spend, available in beta on Claude Enterprise plans. Owners create one this way:

1. Click "Create tag."
2. Enter a name, like `cost_code`. Names are lowercase with no spaces and can't be changed later.
3. Under Allowed values, select "Predefined values only" so users choose from her list, which she adds under Values, or "Any value" so they enter their own.
4. Optionally turn on the "Required" toggle to make users set a value on new projects.
5. Click "Continue."

Required tags only apply to new projects created on the web, so existing projects aren't affected. Tag names and values are visible to all users in the organization, so sensitive information should stay out of them.